Priya has taken over platform operations at a language-tutoring company, along with Terraform code she didn't write. One Anthropic workspace shows a requests-per-minute limit, and she wants to know whether the number was set for that workspace or simply comes down from the organization.

The Anthropic Terraform provider, which is in public beta, answers this in its `anthropic_workspace_rate_limits` data source. Each entry under `items.limits` carries a read-only nested object, `items.limits.source`, that records where the limit's `value` comes from. It has two attributes. `workspace` means a workspace-level override is stored, and `organization` means none is stored, so the organization's value applies.

To see both kinds, Priya turns on `include_inherited`, since only overridden limiter types are listed by default:

```hcl
data "anthropic_workspace_rate_limits" "tutoring" {
  workspace_id      = var.workspace_id
  include_inherited = true
}
```

She then reads `source` beside each limit's `type` and `value`.